**Q: Been building MCP gateways for a while. What does the Progressive Disclosure Working Group actually count as success?**

The group measures itself over three horizons. In the short term, success means documented consensus on requirements and an evaluation of existing approaches. In the medium term, it means a clear recommendation on whether organizing primitives should be handled by a convention, a protocol extension, or both. In the long term, the target is an interoperable grouping convention across Model Context Protocol (MCP) servers and clients. The primitives in question are MCP's Tools, Resources, Prompts and Tasks. The Progressive Disclosure Working Group gathers requirements from gateways as well as clients and servers, so your experience is relevant input.